A legal question can land in one of three calibration categories or in none, and each outcome has its own scripted reply. For "usually FYI": "You're fine — [pattern]. Ship it." For "usually requires work": "Needs a [PIA / vendor review / claims check]. Takes [timeline from table]. Want me to start it?" For "usually blocks": "Hold on — [pattern]. This needs a real look before anyone commits to a date. Let's talk." An unmatched question is declared as such and sent for a human look. These replies come from the `is-this-a-problem` skill in the product-legal plugin of Anthropic's anthropics/claude-for-legal repository.